Keyword, backlink and competitor research can be run from Claude using Semrush, Ahrefs or DataForSEO, according to a Claude marketplace listing. A backlink is a link from another site pointing to the one being studied. The listing credits this research to Markifact's SEO MCP, which is the connection used by the search engine optimization plugin called SEO by Markifact.